**When every candidate falls short on both counts**

To be adopted, a cost change had to save 15% and pass at least 45 of 57 held-out tasks (78.9%). The candidates managed 10% to 14% and 77.2%, whether `low` effort, either of two prompt edits, or both levers together. The starting setup, Claude Sonnet 5 at default effort with caching ($0.062 USD, 79.5%), therefore stood. Reaching that conclusion on tau2-bench retail took Anthropic $120 USD and about 19 evaluation runs, in its second search with the Claude API skill's `hillclimb` command.